**My coworker and I both mentioned Claude in the same Slack channel and got different "disabled" messages. Hers had an admin settings link, mine went to a product page. Are these two separate problems?**

They are the same problem with different wording. In Claude Tag's reply, only the opening sentence, "Claude is disabled in this channel.", stays fixed. What follows depends on who sent the mention. The version that continues "Your admin can re-enable it here." links to admin settings. A sender who isn't a Slack workspace admin is instead told to ask their Claude workspace owner to re-enable it, and the link goes to the Claude Tag product page. If you got the product page link, you most likely aren't a Slack workspace admin.